**The hierarchical pattern after a Skill's first version**

The hierarchical pattern used to create an Agent Skill carries on unchanged when the Skill is improved later. It involves two Claude instances and three alternating activities. The developer works with Claude A, the expert instance, to refine the Skill's `SKILL.md` instructions. The developer then tests with Claude B, the agent that has the Skill loaded. Finally, the developer observes how Claude B behaves and brings those insights back to Claude A.